**I counted the tokens in a skill's frontmatter myself and got a bigger number than the TypeScript Agent SDK's `getContextUsage()` reports for that skill. Is the SDK undercounting?**

The SDK is measuring something different. In the `getContextUsage()` response, `skills.skillFrontmatter` divides the tokens of the skill listing among the skills included in it. Each per-skill count measures that skill's listing entry as Claude Code actually sends it, and this entry can be shorter than the skill's full frontmatter. A smaller reported figure is consistent with that.

```typescript
// q is the Query object that query() returned
const usage = await q.getContextUsage();
for (const skill of usage.skills?.skillFrontmatter ?? []) {
  console.log(skill.name, skill.tokens);
}
```

The `skills` field is optional, which is why the example guards against its absence.